**Q: How many repositories can a Claude Tag Bundle take through the API?**

The Claude Tag API (beta, Claude Enterprise only) has four repository limits. They apply only to repository updates that add an entry, and a request over any of them returns `400` with `repository_limit_exceeded`.

| Limit | Value |
| --- | --- |
| Distinct entries in a list that you add to | 1,000 |
| GitHub organizations and personal accounts in which the Bundle holds access | 32 |
| Individually named repositories with write access in one GitHub organization or personal account | 5,000 |
| Read-only repositories in one GitHub organization or personal account | 5,000 |

An update that only removes entries isn't subject to these limits.